Rosa, a wedding planner, builds a seating chart with Claude at her desk. Later, on the train, she opens Claude for iOS to send it to the couple and cannot find a way to let them in. She also wonders whether they could already see it.

They could not. The chart is a Claude artifact, and every artifact starts private to the person who made it, whether it came from a chat, a template, or Claude Code. Nothing is shared until Rosa shares it.

Her phone is the obstacle: sharing settings can't be changed in Claude for iOS or Claude for Android. Rosa needs to open the artifact in Claude on the web or Claude Desktop, click "Share," choose who can open it, and send the link from there.